The `ant` CLI, in the preview build that the "Agents that remember" workshop downloads, has three command groups for Claude Managed Agents memory stores. `beta:memory-stores` covers store CRUD: create, retrieve, update, list, delete and archive. `beta:memory-stores:memories` handles individual memory entries, and `beta:memory-stores:memory-versions` handles edit history. Each group explains itself with `--help`:

```bash
ant beta:memory-stores --help
ant beta:memory-stores:memories --help
ant beta:memory-stores:memory-versions --help
```